**Rolling out a colleague's personal plugin to a whole group**

*One of our analysts built a plugin under her own account. As a Claude Enterprise admin, can I use the API to switch it on for the finance group?*

Not through installation settings. In the Plugins API, which is limited to Claude Enterprise organizations, an installation setting decides who can use an **organization-owned** plugin, either for the entire organization or for a single group. Your analyst's plugin is member-owned, so the endpoints under `/v1/organizations/plugins/{plugin_id}/installation_settings` return `404` for it.

Member-owned plugins have shares instead, which record who the owner has shared the plugin with. You can read them with `GET /v1/organizations/plugins/{plugin_id}/shares`, but shares are read-only in this API.